Olumide, a data analyst who scripts everything in Python, started writing a scraper so that his agent could answer colleagues' questions about Claude Code from the official docs. A scraper is unnecessary, because the documentation has a Model Context Protocol (MCP) server that an agent can reach over HTTP. MCP is the open standard for connecting agents to external tools and data.

In the Python Claude Agent SDK (`claude_agent_sdk`), he describes the server in `mcp_servers` on `ClaudeAgentOptions`, permits all its tools through a wildcard in `allowed_tools`, and reads the answer from a successful `ResultMessage`:

```python
import asyncio
from claude_agent_sdk import query, ClaudeAgentOptions, ResultMessage


async def main():
    options = ClaudeAgentOptions(
        mcp_servers={
            "claude-code-docs": {
                "type": "http",
                "url": "https://code.claude.com/docs/mcp",
            }
        },
        allowed_tools=["mcp__claude-code-docs__*"],
    )

    async for message in query(
        prompt="Use the docs MCP server to explain what hooks are in Claude Code",
        options=options,
    ):
        if isinstance(message, ResultMessage) and message.subtype == "success":
            print(message.result)


asyncio.run(main())
```